**Claude error: "This promotion is not available for your account"**

The message "This promotion is not available for your account" is a Claude error about eligibility. It means that the user is ineligible for the promotion for one of two reasons: the user is an active paid subscriber, or the user has been a paid subscriber in the past. Both cases follow from the general rule that Claude coupons and promotions are only available to people trying out a paid plan for the first time.